**Briefing by topic: where each figure lives in a 10-K or 10-Q**

This briefing regroups the extraction rules in `references/sec-filings.md`, part of the 3-statement-model skill in the model-builder plugin of anthropics/financial-services, by topic rather than by statement.

**Revenue and operating costs.** On the Consolidated Statements of Operations, Net revenues or Net sales maps to Revenue, Cost of goods sold to COGS, and Selling, general and administrative to SG&A. Segment breakdowns and geographic splits come from the Revenue note.

**Depreciation and investment.** Depreciation and amortization maps to D&A on both the income statement and the cash flow statement. If D&A is embedded in COGS or SG&A, the cash flow statement supplies it. Capital expenditures maps to CapEx, and the Property, Plant & Equipment note gives gross PP&E, accumulated depreciation and useful lives.

**Working capital changes.** Changes in accounts receivable, inventories and accounts payable become ΔAR, ΔInventory and ΔAP.

**Financing.** Interest expense, net maps to Interest Expense. On the cash flow statement, Proceeds from or Repayments of debt map to Debt activity, Proceeds from issuance of common stock to Equity Issuance, and Dividends paid to Dividends. The Debt note holds the maturity schedule, interest rates and covenants, and the Leases note separates operating from finance lease obligations.

**Tax and profit.** Income tax expense becomes Taxes. Net income becomes Net Income on both the income statement and the cash flow statement.

**Irregularities.** Material "Other" items call for a breakdown from the notes. Restated figures are used and noted in assumptions. A fiscal year that differs from the calendar year is labeled by its end, for example FYE Jan 2025.